**Q: My tool definitions hurt twice on the Claude API: they crowd the window and they inflate the bill. Tool search or prompt caching?**

Use both, since each addresses tool definitions in a different way.

Tool search handles the crowding. Definitions marked `defer_loading: true` stay out of the context window until Claude asks for them through a tool search tool, at the price of one extra turn per lookup.

Prompt caching handles the bill. It makes stable definitions cheaper when they repeat across requests, but it doesn't reduce the number of tokens in context.

Combined, tool search means fewer definitions are loaded, and prompt caching amortizes the cost of the definitions that remain.